An IT administrator keeps an inventory of the add-ons that staff connect to Claude. The sales team has asked for a PowerPoint plugin, and her inventory form needs the exact name of every tool it makes available.

The plugin is Plus AI MCP, listed on the Claude marketplace for creating and editing PowerPoint presentations with Plus AI. It exposes seven tools:

```
continue_presentation_agent_session
create_presentation
create_presentation_with_agent
get_presentation_agent_session
list_files
open_presentation
upload_file
```

Two of the names begin with `create_presentation`, two end in `presentation_agent_session`, and the other three are `list_files`, `open_presentation` and `upload_file`. She can copy all seven into the form as written. Her entry can also note that each user connects a Plus AI account, and that presentation creation and editing require eligible account access and use Plus AI credits.